**`/security-review` in a repository with no remote**

Claude Code's `/security-review` diffs against `origin/HEAD`, so the repository needs an `origin` remote. Add one and fetch before creating the ref:

```bash
git remote add origin <url>
git fetch origin
```

If the remote is empty, push your branch first with `git push -u origin HEAD`, then name that branch in `git remote set-head origin <branch>`. In that case `origin/HEAD` points at the branch you just pushed, and `/security-review` sees an empty diff until your branch diverges from it.